**"Require SSO for Claude" and existing accounts**

"Require SSO for Claude" is the setting that enforces single sign-on (SSO) for a Claude organization. When it is enabled, users who hold existing Free, Pro, Team, Max or Ultra accounts on the verified company domain, and who are not added to the SSO application, cannot access those accounts. The accounts are not deleted. They are inaccessible because these users have no way to log in via SSO.